Free text gets attached to a security control attestation in claude.ai when the Security posture page poses a question and the person attesting writes a reply. Some data-handling settings, for example those of a HIPAA-ready Enterprise plan, can leave an organization unable to save such text. In that case the box for it is absent from the page, and nobody is asked for an answer. Anthropic's term for the saved reply is the comment.